Surfacing feature requests, clustering customer comments into themes and tying the resulting insights straight to work items are the outcomes Claude aims for when it submits, updates and analyzes customer feedback in Craft.io, a product management platform. Among the capabilities on Craft.io's Claude marketplace listing, the one that covers this work is labeled "Feedback triage."